Joel Hron, CTO of Thomson Reuters, and his team were described in Anthropic's July 8, 2026 article on the company as eager to push the boundaries with Claude Fable 5 and with future Claude models. The article named three areas. One was longer-horizon work, another was better context management, and the third was tool calling that the team could count on across the whole chain of tasks an agent runs. Thomson Reuters builds AI for legal, tax, accounting, compliance and other high-stakes professional workflows, including its legal AI platform CoCounsel Legal.